How large can the reasoning allowance get? An engineer at a board-game publisher asks this while configuring two Claude API tools: a rules explainer that answers in one pass, and a playtesting agent that calls a simulator repeatedly and reasons after each result.

Both use extended thinking, the deprecated setting for earlier Claude models where `thinking.budget_tokens` sets a fixed thinking budget. The ceiling differs between the two tools. For the rules explainer, interleaving isn't in effect, so the budget must stay below `max_tokens`. The playtesting agent sends the `interleaved-thinking-2025-05-14` beta, which lets Claude think after tool results on the models where it works. In that case the limit is the model's context window: the budget can equal the window size but not exceed it. Crossing either ceiling produces a 400 `invalid_request_error`. Claude Opus 4.6 ignores this beta.